**Q: I'm new to Zoom development and my Android video app is misbehaving. What's the very first thing I should rule out?**

Start by making sure you know which Zoom product you are integrating. The Video SDK Android preflight runbook in the partner-built Zoom plugin (`anthropics/knowledge-work-plugins`) calls this confirming the integration surface, and it is the first check on its list.

Confirm that your app is a Video SDK custom session flow for Android and not a Meeting SDK integration. Then verify that your UI and state are driven by session events rather than by meeting semantics. If you build on a wrapper platform, where JavaScript code talks to native code through a bridge, the runbook also requires JS/native bridge synchronization checks.